The `sk-ant-admin01-...` format identifies an Admin API key, a credential that the Compliance API session endpoints refuse. A call authenticated with one gets 403 Forbidden from the local family (sessions on users' machines) and from the remote family (sessions in the cloud) alike. These endpoints, available only to Claude Enterprise organizations, expect a Compliance Access Key that has the `read:compliance_user_data` scope.